**Worked example: improving a claims-review agent**

This hypothetical follows a team applying the evaluation practices that Anthropic's forward deployed engineers recommend to an agent that approves or denies claims.

The team first turns its acceptance criteria into graders. Answers that can be matched get code-based checks. Judgment calls get a model score against a rubric drafted by subject matter experts (SMEs), who review a sample. Following the engineers' usual practice, graders are weighted by the cost of an error, which in most regulated workflows makes a missed error count far more than a false alarm.

One command in the evaluation harness sends every case through the agent, grades the results and reports a score to compare with the previous round. Since each round includes all cases plus graders and long runs grow costly, the team set a budget and stop rule beforehand. SMEs leave feedback in a simple review UI without touching code, and each correction becomes a new eval case.

Claude Code then groups the trajectories and feedback into failure modes. Suppose stopping before verifying the output is the most common mode, while the latest complaint involves a wrong tool choice. The team tackles verification first, because clustering before patching tunes the agent to the whole workflow rather than to single cases. An agent drafts the prompt or skill change, and an engineer reviews it.

One apparent failure is a labeling error: a reviewer marked a case "approve," but the agent correctly denied it because the policy was updated last quarter. The team fixes the ground truth, as Anthropic's engineers say they often do.

The change gets a quick check on a smaller subset, then a full run. Before shipping it as a versioned release, the team tests against a held-out set never used for tuning, since repeated prompt and skill edits can fit the eval set rather than the task.